**Which executors benefit from a reminder to consult the advisor?**

A gain of roughly 7 percentage points in task pass rate is what Anthropic measured when Claude Haiku 4.5, acting as executor (the model doing the task), was reminded partway through a conversation to call the advisor tool, a beta Claude API feature for consulting a stronger model. The same reminder left Sonnet pass rates measurably unchanged and lowered Opus pass rates slightly. Leave this reminder, known as the mid-conversation nudge, out when the executor is Opus.